Before launching a webinar portal, a tech lead wants a short review checklist so that the embedded Zoom video comes out sharp for attendees.

The HD video resolution guide in the partner-built Zoom plugin for Claude (anthropics/knowledge-work-plugins repository) names five best practices for HD in Zoom's web SDKs:

1. Size the container correctly, since video scales down when its container is too small.
2. Handle window resize, adjusting quality to the available space.
3. Check support for SharedArrayBuffer, the browser feature required for sending 720p video.
4. Limit concurrent HD streams, because the Video SDK allows at most two 720p streams.
5. Maintain a 16:9 aspect ratio.

The lead can turn each item into a review question and confirm that the code covers all five before release.